After a successful edit of a Claude Managed Agents agent, the caller receives the agent object itself, with status 200. An excerpt looks like this:

```json
{
  "id": "agent_011CZkYpogX7uDKUyvBTophP",
  "archived_at": null,
  "created_at": "2026-03-15T10:00:00Z",
  "multiagent": null,
  "name": "My First Agent",
  "type": "agent",
  "updated_at": "2026-03-15T10:00:00Z",
  "version": 1
}
```

Beyond the fields shown, the full body has `description`, `system`, `model`, `tools`, `skills`, `mcp_servers`, `metadata` and `execution_identity`. This `BetaManagedAgentsAgent` object is what the beta Update Agent endpoint, `POST /v1/agents/{agent_id}`, returns.